# Testing identity assertion validation for Enterprise Managed Auth

Enterprise Managed Auth (EMA), which Claude calls auto-connect, lets organizations on Claude Team and Enterprise plans connect their users to an MCP connector without an OAuth consent screen. Claude presents the connector's authorization server with an identity assertion, a signed JSON Web Token, and the server returns an access token. Each workspace, meaning a customer's tenant in the developer's product, trusts one or more issuers of these assertions.

Pre-launch testing begins with the case that should succeed. An assertion from a registered issuer has to sign in the right user, and the developer checks this twice: once with `resource` present and once without it.

Several refusals concern `iss`, which names the issuer. The server rejects an `iss` that no workspace has registered, and a near match counts as unregistered: an `iss` that differs from a registered issuer only in its path is refused. An issuer that a workspace has since removed or replaced is refused too.

Two more refusals involve `aud_tenant`, the tenant ID. If several workspaces have registered the same `iss` and no `aud_tenant` picks one of them, the server refuses the assertion. If `aud_tenant` names a workspace that has not registered the `iss`, the server refuses that as well.

Finally, the server checks reuse and audience. An assertion is accepted only once, so a second presentation fails. The `aud` value must be the authorization server's own issuer, and an assertion carrying any other `aud` is rejected.